Choosing between Hosted on Azure and Hosted on Anthropic is the last open item for a team building a podcast show-notes writer with Claude in Microsoft Foundry. The developer would like the option of having Anthropic not retain the calls, and worries that picking the wrong hosting option would close that door.

The arrangement in question is legacy zero data retention (Legacy ZDR), and the hosting choice doesn't decide it: on Foundry, Legacy ZDR is available under both options. Three other conditions do apply. The customer has to be eligible, has to request it, and needs Anthropic's approval.

The request goes to either the team's Anthropic account team or its Microsoft seller. Until Anthropic enables Legacy ZDR for the team's Azure subscription, it is off.